Preserved thinking on the Claude API is never a reason to keep sending a secret, injected text or personal data that must be deleted. Such text is removed from `system` and `tools` in conversations already running, not only in new ones, and every thinking block in those conversations is deleted, `redacted_thinking` included. Each block can repeat the text, and its contents cannot be read or edited. Setting `prefix_mismatch_behavior` to `"drop_block"` does not do this job, since it leaves the blocks in the stored history.